**The `answers` field of `AskUserQuestion`**

`answers` is a dictionary on Claude Code's built-in `AskUserQuestion` tool that maps each question's text to an answer string. On the input side, the permission system populates it with what the user chose. For a multi-select question, the answer is still one string, made by joining the selected labels with commas. Python Agent SDK code may supply a list of labels on input, and that list is coerced to the comma-joined form.

```python
# input
"answers": dict[str, str] | None
# output
"answers": dict[str, str]  # question text -> answer string
```